Quotes from a moving company's assistant come from in-house distance and crew functions plus web search, all through the Claude API. The developer attaches a note to each batch of results and sees two similar failures, each with its own rule.

`tool_use ids were found without tool_result blocks immediately after` means some `tool_use` IDs got no answer, or `tool_result` isn't the first content block in the user message. Return one `tool_result` for every `tool_use` block, and put those blocks before any text.

`was found without a corresponding ... block` is stricter. It concerns a server tool still waiting to run. When the previous `stop_reason` was `tool_use` and the request still defines that tool, the cause is content after the `tool_result` blocks. Reordering the note won't help: send only the `tool_result` blocks, one per client `tool_use` block.